`sshTransport` (beta) was added for third-party (3P) deployments in Claude Desktop v1.52386.0 (2026-09-10) and chooses the SSH engine that carries Code sessions. The value `system-openssh` runs the OpenSSH `ssh` program on the device, so connections can use the organization's own SSH setup, such as Kerberos sign-in, including on Windows. The value `builtin` uses the app's built-in SSH library. Leaving it unset or choosing `auto` keeps the build's default.